# Administrator questions about copying Claude Desktop on 3P data

These answers cover copying a user's Claude Desktop on third-party (3P) folders to a new device.

**Can the user name change?** No. A different OS user name or home-directory path makes Code sessions, scheduled tasks, plugins, and project folders stop working. Use an export and import in that case.

**Can the hardware or app version differ?** The platform (macOS, Windows, or Linux) and CPU architecture must match. Claude Desktop on the new device can be the same version or newer.

**What about our credential setup?** Set up whatever the configuration relies on as it was on the old device, for example a credential helper or other helper script, an AWS named profile, or a Google Cloud credentials file.

**How do both devices count as one organization?** Under MDM, which includes a profile that only points to a bootstrap server, both managed configurations set the same `deploymentOrganizationUuid`, or neither sets it. The configuration must be in place before the app launches. Under the Enterprise Admin Console, you deploy no managed configuration, and the user signs in to Claude with the same account and organization.

**The user moved their Claude files folder. Which one do we copy?** Copy both. Before quitting the app on the old device, note the current folder under **Storage folder** in **Settings > Desktop app** (**Cowork files** in **Settings > Cowork** before version 19.9903.0). Projects that already had a folder in the earlier location keep using it.

**Where else do project files live?** From version 20.24353.0, files that the user added to projects can be in a `Claude/Projects` folder that the app created inside a folder you list in `allowedWorkspaceFolders`. Include any such folder in the copy.